**Carrying a compacted Claude conversation forward in C#**

A chat loop that uses compaction (beta flag `compact-2026-01-12`) has to return more than the visible text of each answer. The reply may include thinking and compaction blocks, and those should reach the next request unchanged. The Anthropic C# SDK pattern converts every block, with no filtering, by wrapping its JSON. The converted list then becomes the content of one assistant message, whose type is `BetaAssistantMessageParam`.

```csharp
using System.Linq;
using Anthropic.Models.Beta.Messages;

BetaMessage resp = await client.Beta.Messages.Create(betaParams);
var blocks = resp.Content.Select(b => new BetaContentBlockParam(b.Json)).ToList();
messages.Add(new BetaAssistantMessageParam { Content = blocks });
```